A translation agency's engineer wants Claude Opus 5.5 to work a desktop terminology manager. He has drafted a JSON description of mouse and keyboard inputs, including an extra "typing speed" field, and is looking for the place to submit it.

No such place exists. The computer use tool on the Claude API is schema-less: the input schema is part of Claude's model, so the developer doesn't provide one and can't change it. Declaring the tool takes one entry in `tools`:

```json
{"type": "computer_toolset_20260801"}
```

His effort belongs on the execution side, which has four parts: a display for Claude to interact with, handlers that perform each action, code that extracts and runs the tool calls in Claude's responses, and an agent loop that returns results and repeats. The Python and TypeScript SDKs also have a computer toolset class, in beta, as a starting point.